`MerchantToolExecutor` is a class in `executor.py` of the `merchant_agent` package, the shared core of the merchant agent in anthropics/commerce-agents. It has one handler per tool over the shared frame, and it is subclassed and passed on as `executor_class`. The same module also holds `build_memory`. The package's tests run with this command:

```bash
pytest merchant-agent/core/tests
```